**The minimum an MCP tunnel proxy configuration has to contain**

A proxy needs to know where to listen, which certificate and private key to serve, and which upstream URL each hostname maps to. No default exists for any of these in MCP tunnels on Claude Platform (research preview), so the configuration must set `listen_addr`, `tls.cert_file`, `tls.key_file` and `routes`. The place they live depends on the deployment method. Compose users write them in `/etc/mcp-gateway/config.yaml`, while Helm users supply them as `gateway.config.*` values, from which a ConfigMap is rendered.